**Q: I assumed the "prompt recipes" for Claude Code are special commands that only work in one interface and must be typed word for word. Is that right?**

No, on both counts. Claude Code's prompt recipes are prompt patterns written in ordinary language for everyday development tasks: exploring unfamiliar code, debugging, refactoring, writing tests and creating PRs. Every recipe works in any Claude Code surface, so you aren't tied to one interface.

The wording is meant to be adapted to your project. A recipe such as this one names an example file:

```text
suggest how to refactor utils.js to use modern JavaScript features
```

In your own repository, you would replace `utils.js` with the file you care about and rephrase the request to fit your code.